**Printing a full member roster without pagination code**

A roster of everyone in an Anthropic organization, with ID, email address and role, needs no cursor handling in Python. One `for` loop over the Claude Admin API's member list is enough, since the SDK's iterator keeps fetching pages automatically. The number passed as `limit` only decides how many members come back per page, so it should not be relied on to stop the output early. The call is `client.beta.organization.users.list()`, found in SDK releases dated August 26, 2026 or later:

```python
for user in client.beta.organization.users.list(limit=10):
    print(f"{user.id}: {user.email} ({user.role})")
```